**Can I assume that a call with automatic resuming always hands back a finished turn? I index straight into the first content block.**

That assumption can break. With Resumable Messages (beta), the Claude SDK's automatic resuming stops in two situations: the turn reaches the limit you set, or a response comes with no resumption token. In both, you receive the turn in whatever state it reached.

A block that Claude hadn't finished is placed in `incomplete_content`, and `content` can be empty. Check that `content` has entries before reading the first one, and look at `incomplete_content` to see whether a block was cut short. If the cut-off block is a tool call, don't parse or run it.